PHP code that sends requests to Claude models numbered 4.6 or lower on Amazon Bedrock needs an Anthropic SDK release older than the switch to API version `2026-10-21`, because those models can reject that version with a 400 error. For the `bedrock-runtime` endpoint, one Composer command handles this by capping the Anthropic package under 1.0 and pulling in the AWS SDK for PHP. The packages are `anthropic-ai/sdk` and `aws/aws-sdk-php`:

```bash
composer require "anthropic-ai/sdk:<1.0" aws/aws-sdk-php
```